**How to prepare an AWS team for the Claude Platform on AWS**

The Claude Platform on AWS gives AWS customers access to Claude Platform features with AWS authentication and billing. These steps cover what to check before and during first use.

1. **Check for an existing Bedrock private offer first.** A customer who has one should contact their Anthropic or AWS account executive before getting started, Anthropic advises, so that discounts are applied correctly. The order matters because discounts cannot be applied retroactively to usage incurred before a Claude Platform private offer is accepted.

2. **Plan access with the credentials you already have.** Authentication runs through AWS IAM. Customers use their existing AWS credentials and IAM policies, so teams stay within the tools and permissions they already manage.

3. **Look to CloudTrail for audit logs.** Audit logging for the Claude Platform on AWS runs through CloudTrail.

4. **Tell finance where the charges will appear.** Billing comes through a single AWS invoice, and that invoice fully retires against existing commitments.

5. **Build and test in the Claude Console.** Customers of the Claude Platform on AWS get access to the Console, which is Anthropic's development environment for building and testing with Claude. It includes management for agents, skills, environments, vaults, observability tools and more.

To begin, Anthropic directs customers to visit the Claude Platform on AWS or to explore its documentation.